A product manager for a fleet-maintenance dashboard wants trucking companies to pay for the dashboard's Claude usage themselves. She worries that a finance person at each company would have to grant permission every month, or before every report.

With Linked billing, part of the beta Claude Platform OAuth service, the customer approves the developer's OAuth app once. The OAuth app is the product's registration with Anthropic. That single approval creates a connection, which ties the customer's Claude organization to the app. The connection lasts until one of the two parties ends it: either the customer or the developer can do so. The dashboard therefore needs a one-time linking step for each trucking company, and the team should plan for the case in which a company later ends its connection.